**Q: My assumption is that connecting an assistant through the Monk MCP server gives it unrestricted access, with no permissions applied. Is that how it works?**

No, not as Monk's listing in the Claude marketplace describes it. The Monk MCP server, which connects AI assistants to a user's instance of the Monk Finance Platform, provides tools for querying and interacting with your data "with configurability and permissions enforced by security roles." In other words, security roles govern what is permitted. The listing also says that the server maintains control through three kinds of features: authentication, authorization and risk mitigation. These are the listing's own claims about the server, and it names the features without explaining how each one operates.